Suppose the same key has one value in your user settings and another in the project's settings. Claude Code lets the project value win, and a local value would override both, because a closer scope beats a broader one. Ahead of those three come managed settings, which apply first whenever they exist. This is how Claude Code merges its managed, local, project and user settings scopes.